**Curious how line-item cost breakdowns work in the Usage and Cost Analytics API. I assumed each row still carries a text label saying what the charge is.**

That label is gone. The legacy cost report offered `group_by[]=description` and a `description` string, but the beta Analytics API has neither. Group by structured dimensions instead: `model`, `cost_type`, `token_type`, `context_window`, `service_tier`, `inference_geo` and `speed` all fit in one request. Rows show the actual service tier, where legacy cost rows said only `standard` or `batch`. `amount` is in cents with six decimal places (`"123.450000"` rather than `"123.45"`), and the new `list_amount` gives the cost at list prices. In the Python SDK:

```python
import anthropic

client = anthropic.Anthropic()

rows = client.beta.organization.analytics.cost.list(
    starting_at="2026-09-01T00:00:00Z",
    ending_at="2026-10-01T00:00:00Z",
    group_by=["model", "cost_type", "token_type", "context_window",
              "service_tier", "inference_geo", "speed"],
    limit=1000,
)
```